**Q: Surely the Default Workspace stays on standard retention after we accept the Platform Zero Data Retention terms? We have Legacy ZDR and wanted to leave ineligible customers there.**

Don't count on that. With Legacy ZDR, accepting the terms in the Verification Portal gives your workspaces access with zero data retention (ZDR) to the Claude models that your terms cover. Once access is on, it covers every workspace without 30-day retention in the organization that serves your customers, and the Default Workspace is included.

Customers who aren't eligible must use standard data retention on those models. Set up their separate workspace with 30-day retention before you send their requests to these models.